**`enforcement.fail_closed_on_error`**

Setting `enforcement.fail_closed_on_error: true` switches a Claude apps gateway from its default fail-open behavior to fail closed. It matters when the spend check, a Postgres query with a two-second timeout, finds the store unreachable or times out. In that case the gateway rejects the request with a `429` status and error type `billing_error`. The message reads:

```text
spend limit unavailable
```

The response includes no period, no reset time, and no `retry-after` header.